A chat bot posts approval buttons into a film studio's team channel whenever the render-farm agent needs a go-ahead. The bot's trigger is the signal that the session has gone quiet. The developer plans to adopt async tools and wants to know whether that trigger will hold.

It will not hold reliably. In Claude Managed Agents, an `always_ask` call normally makes the session emit `session.status_idle` with `stop_reason.type: requires_action` and pause. With async tools, only the call that asks for confirmation waits, and `session.status_idle` might not come.

The bot can key on the call itself. When an `agent.tool_use`, `agent.mcp_tool_use` or `agent.custom_tool_use` event has `evaluated_permission` equal to `"ask"`, it posts the buttons and later replies with that event's `sevt_...` ID:

```json
{ "type": "user.tool_confirmation", "tool_use_id": "sevt_abc123", "result": "allow" }
```